An infrastructure engineer at an insurance broker notices that one of the apps his team linked to Claude has its login page at a different address from the app link itself, and that page depends on headers he configured. His company uses Claude Desktop on third-party (3P), where Claude runs through a provider the organization chooses, and the link is a managed connector; connectors let Claude work in other apps. According to Anthropic's December 12, 2026 changelog, since December 4 the headers that admins set for managed connectors go only to each connector's own address. A sign-in page at another address therefore doesn't receive them. If it needs those headers, he has two ways to keep sign-in working: move the page to the connector's address, or exempt it at the organization's gateway.